**Going beyond the current copy of a review file**

Someone who can already read Transcripts and Safety Cases in your Enterprise Frontier Safeguards (EFS, in beta) customer-owned S3 bucket may also need a file's earlier versions. That takes two more permissions in the user's IAM policy, confined like the read permissions to `transcripts/` and the review prefixes (`review-cases/`, `review-responses/`, `review-summaries/`, and `review-notices/`). The two to allow are `s3:GetObjectVersion` and `s3:ListBucketVersions`.